If you want a copy of the summaries Claude has written about your own usage patterns, request a data export from your Claude account. The export contains your saved monthly recaps, the reports found under Reflect in Settings on Free, Pro, Max, and Ultra plans. Don't expect every recap ever generated to be there. Anything you deleted is excluded, along with some recaps that the app has hidden, for instance because a newer one superseded them or because a chat, session, or task they relied on was deleted.